Four answers tell you whether your team is ready to hold Sealed Safety Data in its own Amazon S3 bucket. Is there an Organization Admin to get the setup file and connect the bucket in the Claude Console? Does the Console's Programs page list Enterprise Frontier Safeguards with a **Configure** button, confirming access? Is a cloud account chosen for the bucket? Are the bucket, its key, and the roles safe from automated deletion? A yes to each meets the prerequisites for customer-owned storage, a feature of the Enterprise Frontier Safeguards beta.